`message_stop` is the stream event to wait for before executing any tool that Claude called, and `stop_reason` must also be `tool_use`. The reason is that the final message assembled by a Claude SDK stream helper can end with a `tool_use` block whose input is incomplete, for instance when strict tool input fails its schema on Claude Opus 5.6 or Claude Sonnet 5.6. Older versions of the SDK tool runner (beta) can run such a call, so update the SDK.